Rotating the Cloudflare connector secret of an MCP tunnel issues a new token and invalidates the one before it. In Anthropic's Compliance API, the activity feed at `GET /v1/compliance/activities` reports the rotation with the tunnel in `tunnel_id` and the new token's id in `tunnel_token_id`, both of which are required. Someone looking for the id of the invalidated token won't find it in this entry, because it isn't recorded there. An optional, nullable `reason` string may be included. The entry's type is `tunnel_token_rotated`.